**Q: Copyright is international under Berne, so a DMCA-style notice works basically the same everywhere, right?**

No. The takedown skill in the ip-legal plugin of Anthropic's claude-for-legal repository separates two things. Copyright subsistence, meaning the existence of the right, is multilateral under Berne. Enforcement mechanics, however, are specific to each jurisdiction. The skill names the EU Digital Services Act Art. 16, the UK Online Safety Act and the India IT Rules 2021 as examples of notice-and-action regimes outside the US. It says such regimes differ materially from DMCA §512, which is US federal law, in three respects: the elements a notice must contain, how counter-notices work, and liability for misuse.